# Troubleshooting the setup of Claude Desktop on 3P with Claude Models on Google Cloud (Anthropic managed)

These entries cover the in-app configuration window (**Developer > Configure Third-Party Inference…**) when the provider is Claude Models on Google Cloud (Anthropic managed), the Claude API that Anthropic operates and Google Cloud bills.

**You want to verify in-app Google sign-in, and Test connection doesn't help.**
The **Test connection** button is unable to check this method. Click **Apply Changes** and **Save & Restart**, wait for the app to restart, click **Sign in with Google Cloud**, finish signing in and send a message. A reply from Claude is the confirmation.

**You aren't sure which fields in-app Google sign-in needs.**
The device must run Claude Desktop 19.28495.1 or later. **Credential kind** should read **Interactive sign-in**, with both **Google OAuth client ID** and **Google OAuth client secret** filled in. The **Google OAuth scopes** field stays empty.

**You signed in with gcloud but see no gcloud option under Credential kind.**
The right choice is **Cloud vendor profile**, which is shared with the credentials file method. The difference lies in **GCP credentials file path**: leave it blank, and Claude Desktop uses the Application Default Credentials that gcloud saved on the device.

**A user's gcloud sign-in has expired.**
The user runs the login command again and signs in through the browser:

```bash
gcloud auth application-default login
```

**You don't know when to save for the other methods.**
With gcloud sign-in, a credentials file or a helper script, test before saving. Click **Test connection**, and after it passes, click **Apply Changes** followed by **Save & Restart**.